**Q: To keep our request routing simple, I'd like the whole app to send one user profile ID. Part of the app is promptable, but most of it is non-promptable. Does the majority win?**

It doesn't. When you offer Enterprise Frontier Safeguards (EFS) to end customers (your own customers), traffic from a promptable offering must stay off a shared user profile. That holds even when a single product contains both kinds of offering.

Your routing therefore has to tell the two apart. On Claude Platform, the non-promptable offering can use a shared profile marked as non-promptable, except for end customers who must be eligible. The promptable offering needs a user profile for each end customer, or two for one that serves Claude to its own customers.